An AI governance counsel is onboarding a junior lawyer, who asks where the team's tool keeps three things: which laws it considers, how cautious it is, and which AI uses are allowed.

In the practice profile of the `ai-governance-legal` plugin, from Anthropic's anthropics/claude-for-legal repository, each answer has its own group. The regulatory footprint records the EU AI Act, state AI laws and sector regulators in scope. Risk posture takes one of three values, conservative, middle or aggressive, and it shapes triage and AI impact assessment (AIA) output. The use case registry holds entries marked approved, conditional or never, together with the conditions attached to each.

To see the current values, the junior lawyer can run `/ai-governance-legal:customize`. That skill lists these groups with a one-line summary apiece and allows one of them to be changed.